**We manage Claude Desktop through the console and a Setup configuration. If I push just an announcement through MDM, is that harmless?**

Not entirely. In Claude Desktop on 3P, when `organizationAnnouncement` (since 5.1231.0) sits alone in an MDM (device management) profile, or shares it only with app-behavior keys, your other settings are kept, and the profile's message wins over the console's message.

Such a profile has costs to plan for:

- Update all devices before you deploy it.
- If it is a first profile, it blocks WSL. The `disableWslSessions` key is the one to review for that.
- Over a Setup configuration, it also takes Code's shell offline on macOS and Linux until Setup sets `allowedEgressHosts`.